Rule R6, "Invisible modifications," in the science reference of Anthropic's `k12-lesson-differentiation` skill keeps the phenomenon, the investigation and the core explanation task the same across levels; only the supports differ. All tiers use the same materials and procedure. In the integrated lesson plan, the shared investigation and phenomenon appear once under "ALL STUDENTS." Each tier block references the investigation instead of restating its full text and shows only what differs: scaffolds, conferring prompts and extension.